Priya's data engineering team keeps its shared Claude Code add-ons in one git repository, and she wants her laptop to install from it. In Claude Code, that repository can serve as a plugin marketplace, which is a catalog that Claude Code installs plugins from. A marketplace is added from a git repository, a URL, or a local path.

Inside a running Claude Code session, she types:

```text
/plugin marketplace add <source>
```

From her shell, with no session open, the equivalent command is:

```shell
claude plugin marketplace add <source>
```

To confirm that the add worked, Priya runs `/plugin marketplace list` in a session. After a successful add, the marketplace appears in that list, and she can install from it with `/plugin install <plugin>@<marketplace>`.